Marcus runs a small furniture shop and asks Claude to write "short, friendly product descriptions." Some come back as one-line slogans and others as chatty paragraphs. He keeps adding adjectives to his request, and the results still miss what he pictured.

What fits here is multishot prompting, which means placing examples of the desired output in the prompt. The Claude documentation used in the July 2, 2024 Claude Cookbook guide on retrieval augmented generation named a key benefit: examples help reduce misinterpretation of instructions. Marcus can paste in descriptions he already likes and wrap them in `<examples>` tags:

```xml
Write a short, friendly description of our walnut bookshelf.
<examples>
Oak side table: Small, sturdy, and happy to hold your coffee.
Pine bench: Seats two people, or one person and a dog.
</examples>
```

The samples show Claude what he means by "short" and "friendly."